**Recovering from a thinking block mismatch without a beta header**

*No beta headers in our stack. Claude API says a thinking block is bound to a different conversation. Options?*

Remove the blocks yourself. The 400 `invalid_request_error` opens with the position of the first failing block, in the form `messages.{i}.content.{j}`. From there:

1. Strip the block at that position.
2. Strip every `thinking` and `redacted_thinking` block that follows it within the same message.
3. Do the same in every later message.
4. Retry the request.

For example, if the error names `messages.3.content.0`, that block goes, along with both block types in the rest of message 3 and in messages 4 onward. The removal has to last, so leave the stripped blocks out of all later requests in the conversation.